**Why a response opens with something other than text on Claude Opus 5.6**

On Claude Opus 4.1, 4.5, 4.6, 4.7 and 4.8, a request that never asked for thinking got none. After a move to Claude Opus 5.6, the same Messages API request can return content whose first item is not text. The reason is that Claude Opus 5.6 runs with thinking enabled on all requests, even those that omit the `thinking` field. The leading items are `thinking` blocks.